An organization may want Claude Desktop to stay on Bedrock Mantle or a custom Bedrock base URL while still using the Claude for Microsoft 365 add-in, which supports neither. Editing the Enterprise Admin Console's Connection page would fix the add-in but alter Claude Desktop's connection too. To leave Claude Desktop as it is, the admin deploys the add-in with a connection of its own, has members select "Sign out", and switches off the Office Agents setting "Allow sign-in from the Claude add-in".